**Q: Was wiring Claude into Horizons painful for Hostinger's team?**

According to Hostinger, it was not. Dainius Kavoliunas, who led the Hostinger Horizons project as its Head of Product, said the implementation proved remarkably straightforward. In Anthropic's case study he is quoted as saying, "Integrating Claude family models was a breeze." He credited the documentation in particular: "The API documentation made it simple, clear and fast to get started." Horizons is Hostinger's AI-powered website and web app builder, in which Claude's code generation is combined with the company's existing infrastructure.